# Webhook event data in the Claude API (beta)

A webhook from the Claude API's beta webhooks is a `BetaWebhookEvent` object. Its outer `type` is always `event`, and it has an `id` (a unique event identifier for idempotency), a `created_at` timestamp in RFC 3339 format, and a `data` field. That `data` field is a union named `BetaWebhookEventData`, and every member of the union has its own `type` string. The members cover sessions, vaults, vault credentials, agents, deployments, deployment runs, environments, memory stores, user profiles, external keys and External Storage.

Several families share one layout: an ID field named for the resource, plus `organization_id`, `workspace_id` and `id`.

| Family | `data.type` values | Resource field |
|---|---|---|
| Vault | `vault.created`, `vault.archived`, `vault.deleted` | `vault_id` |
| Memory store | `memory_store.created`, `memory_store.archived`, `memory_store.deleted` | `memory_store_id` |
| Session (three of its types) | `session.updated`, `session.outcome_evaluation_ended`, `session.budget_reached` | `session_id` |

In each row, the resource field holds the ID of the vault, memory store or session that triggered the event. The `id` inside `data` is different from the outer event `id`. It holds the ID of the resource named by the prefix of `type`, and it is deprecated in favor of the named field, such as `session_id` on a session event.

Workspace scope is not universal. Session, vault, vault credential and memory store events include both `organization_id` and `workspace_id`. The data of `user_profile.*`, `external_key.*` and `external_storage.*` events identifies the organization through `organization_id` and has no `workspace_id` field.